**Prompts for the Endor Labs Agent Kit**

The Endor Labs Agent Kit plugin is used through prompts in Claude Code once it has been installed. Its marketplace listing suggests these, among others:

- "set up endorctl" installs and configures endorctl, the Endor Labs CLI.
- "install and authenticate with Endor Labs" gets the user started with their credentials.
- "scan this project for vulnerabilities" runs a security scan on the codebase.